**Q: Hello! My tutoring app raises the difficulty mid-session by rewriting the `system` prompt. We're on Claude Sonnet 5, heading to Claude Opus 5.6. What do I do instead?**

Leave `system` as it is and append a message with `role: "system"` that carries the new difficulty instructions. Claude Opus 5.6 checks that the `system` prompt, `tools`, and messages before each returned thinking block haven't changed, and by default a failure is a 400 error. An appended message respects that append-only rule, and it keeps your prompt cache hits as well. Two conditions apply. You need a platform that supports these messages. Also, Claude Sonnet 5 doesn't support them (nor do Claude Opus 4.7, 4.6, 4.5, and 4.1), so ship the change when you switch models, not before.